Halfway through a long board meeting, a nonprofit's Zoom transcription service stops for good, and the volunteer who maintains it finds "Giving up after" in the log. The service follows the RTMS (Real-Time Media Streams) bot example in the Zoom plugin from Anthropic's knowledge-work-plugins repository, where reconnection has a limit. Each disconnection raises `reconnectionAttempt`, and once it exceeds `config.reconnect_max_attempts`, the `ResilientRTMSConnection` class stops trying and calls `cleanup()`:

```javascript
if (this.reconnectionAttempt > this.config.reconnect_max_attempts) {
    console.error(
        `[RECONNECT] Giving up after ${this.reconnectionAttempt} attempts`
    );
    this.cleanup();
    return;
}
```

The `cleanup()` method closes both the signaling WebSocket and the media WebSocket:

```javascript
cleanup() {
    if (this.signalingWs) this.signalingWs.close();
    if (this.mediaWs) this.mediaWs.close();
}
```

For a bot that reconnects several times and then gives up, the plugin's troubleshooting advice includes raising `reconnect_max_attempts`, for example to 5 instead of 3.